**Why Anthropic cannot always pinpoint one person's training data**

Three circumstances combine when someone asks Anthropic about their personal data in the material used to train Claude. Anthropic does not tie incidentally gathered personal data to any specific individual. Text is not kept inside a model in the manner of a database. After training, the original data is out of the model's reach. The result is a set of limitations on identifying which training information relates to the person making a privacy rights request.